A Save/Risk call, per the call-types guide in the Common Room plugin's call-prep skill, has the goal "Understand and reverse negative trajectory." Preparation involves identifying specific decline signals, meaning what dropped and when, and checking for unresolved tickets. The guide advises acknowledging those signals without being defensive and asking questions before presenting solutions. It also says to have a concrete action plan ready.